# Troubleshooting Enterprise Frontier Safeguards for platforms on Amazon Bedrock

These entries are for platforms that serve Claude to end customers on Amazon Bedrock with Enterprise Frontier Safeguards (EFS), the feature that keeps retained prompts and responses in customer-controlled storage. Each EFS end customer has a Bedrock project linked to a user profile.

**`aws bedrock put-project-data-retention-storage` returns `ConflictException`.** Anthropic's approval is still on its way to AWS. Retry after a few minutes.

**The project ID was passed through the Anthropic SDK's workspace ID argument.** That argument doesn't identify the project. The SDK's `bedrock-runtime` client uses `InvokeModel`, which reads the project from `X-Amzn-Bedrock-ProjectIdentifier`. Install the latest SDK with its Bedrock package and, in Python, set the header:

```python
from anthropic import AnthropicBedrock

client = AnthropicBedrock(aws_region="us-east-1")
message = client.messages.create(
    model="us.anthropic.claude-fable-5-2",
    max_tokens=128,
    messages=[{"role": "user", "content": "Hello"}],
    user_profile_id="uprof_011CZkZCu8hGbp5mYRQgUmz9",
    extra_headers={"X-Amzn-Bedrock-ProjectIdentifier": "proj_abc123def456"},
)
```

**The request uses an application inference profile.** Application inference profiles are not usable in a request that names an end customer's project.

**400 errors start after EFS is turned off.** Once `aws bedrock put-trusted-access-program-project-enrollment` has run with `--opt-in disabled`, any request still naming the project can fail this way. The intended order is to stop sending the project first and disable enrollment second. From then on, Amazon stores and reviews that customer's retained requests.

**A Safety Case response was dropped.** A Safety Case is a report of possible misuse found by automated review, answered with a JSON file in the bucket. Check that file for extra keys. The permitted fields are `schema_version`, `case_id`, `submitted_at`, `determination`, `policy_categories` and `verdicts`, and anything beyond them gets the response dropped.